To shrink output token usage in a moderation system built on the Claude API, ask for less text in each reply. Anthropic's published monthly cost figures for moderation were calculated from its batch processing prompt, so they are approximations that a real deployment may not match. One concrete way to bring output tokens down even more is to stop requesting the written reason for a flag, which means dropping the `explanation` field from the JSON response.